A recipe generator has run on Claude Opus 4.8 without ever asking the model to reason first. Once it moves to `claude-opus-5-6`, the developer spots an unfamiliar item ahead of the recipe in some Messages API responses, although only the model ID changed.

That item is a `thinking` block, the content block type for the model's thinking. Claude Opus 5.6 has thinking on for every request, even one that omits the `thinking` field, so any response can begin with such blocks. Claude Opus 4.8, 4.7, 4.6, 4.5 and 4.1 differ: on those models thinking stays off unless the request asks for it.

It cannot be switched off on Claude Opus 5.6, where `thinking: {"type": "disabled"}` returns a 400 error. The developer selects blocks by `type` to find the recipe and sets `output_config` to `{"effort": "low"}` for less thinking.